Per-agent users in a Keycloak realm are what an administrator acts on to cut off an agent of a self-hosted Claude Managed Agents deployment. Every agent and subagent has its own user, which stands in for the `agent_id` check that Keycloak doesn't perform on workload authorization grants. The deployment's operator names the users concerned, and the administrator disables each of them. The cutoff can lag. A token issued before the change can remain usable for 5 more minutes, except where the MCP server introspects the token each time.